Partway through a tutoring chat, Lucía's C# app needs to change Claude's instructions, for example when a student moves from practice to a timed quiz. Her workaround is to insert a fake user message that begins with "SYSTEM:". She also wants more than a single output token count for her usage dashboard.

Version 12.24.0 of the Anthropic C# SDK, released on 2026-05-28, addressed both wishes. It added support for mid-conversation system blocks, which are system content placed in the middle of a conversation, and for `usage.output_tokens_details`, a field with details on output tokens. The same release added support for the model `claude-opus-4-8`. Lucía upgrades to 12.24.0 or later, replaces her fake user message with a mid-conversation system block, and reads `usage.output_tokens_details` for the dashboard.